While writing an architecture overview for a garden-design app, a developer labels the agent team that drafts planting plans as "stateless: nothing kept after a job." A colleague asks whether that label is right.

It is wrong for multiagent orchestration in Claude Managed Agents (beta), where one agent coordinates others within a session. Sessions are stateful resources, and their transcripts persist until you delete them. The feature is not eligible for zero data retention (ZDR), with one exception: self-hosted Managed Agents under Legacy ZDR. It is also not eligible for HIPAA, a status shared by all Managed Agents sub-features. These terms cover the `/v1/agents`, `/v1/sessions` and `/v1/environments` endpoints.

The overview should describe sessions as stored state, and if the team wants finished planting-plan transcripts gone, the app needs a step that deletes them.